**Triage guide: translating user complaints about Agent Skills into evaluation dimensions**

Feedback from users is part of monitoring a deployed Agent Skill, a `SKILL.md` directory that instructs Claude on Claude Platform. Users describe symptoms in their own words. The five approval-gate dimensions give the owner a way to classify them.

| Complaint | Dimension | Question it asks |
| --- | --- | --- |
| "I mentioned a spreadsheet to discuss the data, and the Skill kicked in." | Triggering accuracy | Active for the right queries, inactive for unrelated ones? |
| "It points to a file that isn't in its directory." | Isolation behavior | Correct on its own? |
| "Our older Skill stopped firing after the broadly described new one arrived." | Coexistence | Does adding it degrade other Skills? |
| "Claude skipped validation and used the wrong library." | Instruction following | Are its instructions followed accurately? |
| "The report is misformatted and lacks data." | Output quality | Are results correct and useful? |

**Confirm which Skills were present.** Check your application's own logs for the Skills included in the request. The Skills API currently offers no usage analytics, so that logging has to be implemented at the application level.

**Rerun the evaluations.** Periodic reruns catch drift and regressions as workflows and models evolve, and they show whether a complaint matches a measurable decline.

**Distinguish repair from retirement.** When output quality is consistently low, rewrite the Skill's instructions or add validation steps. When failures continue across updates, deprecate the Skill.